`/ship` in Claude Code can commit and push onto your own pull request when one is already open for the branch. In some cases it doesn't commit your changes. On bitbucket.org, turn off auto-merge before you run the command, because the push from `/ship` comes before Claude's review and could cause the pull request to merge first.